**`budget` sent alongside `agent` in a session update**

`budget` (`Budget` in C# and Go) is a session field in Claude Managed Agents (beta) whose amount is in cents, so "500" is $5. Keep it out of any update that also carries `agent` (`Agent` in C# and Go) while a workflow run, an execution of an agent-written workflow, is open. The `agent` change returns 400 and the request is rejected whole, so the new budget isn't applied. Hold the `agent` change until every run has its `workflow_run.status_ended`, whether the runs finish or you ask the agent to stop them.